**Restart and renderer refusals in Claude Code**

`Can't restart while work is running in the background` is the message Claude Code gives when it declines to restart because background work is still in progress. Renderer changes have a matching refusal, `Cannot switch renderers while work is running in the background`. A third message, `Cannot switch renderers in this session`, also blocks a renderer switch, but it refers to the session itself and does not mention background work. All three are classed as command-line errors.